The founder of a small recruiting startup runs a bot that attends her company's Zoom interviews, and she now wants it to attend meetings hosted by client companies too. She asks whether the same credentials cover both.

They differ. The meeting-bots guide in the Zoom plugin (anthropics/knowledge-work-plugins) ties the required tokens to the meeting type and the date. Your own meetings need JWT + ZAK. External meetings before Feb 2026 need JWT only. External meetings after Feb 2026 need JWT + OBF. The JWT authenticates the Meeting SDK in every case, and the other two are set on the join parameters:

```cpp
// For own meetings: Use ZAK token
param.userZAK = zakToken;

// For external meetings (after Feb 2026): Use OBF token
param.onBehalfToken = obfToken;
```

Her own interviews use the ZAK token, and client-hosted meetings after Feb 2026 use the OBF token. The plugin's zoom-rest-api skill covers OBF/ZAK retrieval.